Adding a beta header and seeing refusals continue unchanged is expected on the Claude API when the request body has no `fallbacks` field. The header alone does nothing, and a failure that is not a safety classifier refusal never triggers a retry either. These are the starting points for diagnosing server-side fallback (beta) that did not run. Other causes exist: default routing silently drops a model the account cannot access, and the API can skip a fallback model when it cannot enforce the request's schema on it.